Images and links on a customer's page cannot be masked from the agent in a Zoom Cobrowse SDK session. What can be masked falls into three kinds: text nodes, form inputs and select elements. This split between supported and unsupported content is what the zoom-cobrowse-sdk skill, part of the partner-built Zoom plugin in anthropics/knowledge-work-plugins, lists for the SDK's privacy masking feature.